A property-management app has an agent that edits files, talks to a connected ticketing service and calls the app's own "send notice" function. The developer has been planning home-made gates so that some actions wait for a manager.

Claude Managed Agents offers permission policies for this. A `permission_policy` of `always_allow` runs a tool's calls automatically, `always_ask` holds them for your approval, and `auto` has the server evaluate each call. Policies apply to all three kinds of tool: the prebuilt agent toolset, MCP toolsets (capabilities exposed by connected MCP servers) and custom tools. A policy looks like this:

```json
{ "permission_policy": { "type": "always_ask" } }
```

Custom tools need extra care because your application executes them. It must act on the outcome itself: read `evaluated_permission` on the `agent.custom_tool_use` event and, if the call is allowed, run the tool and send back `user.custom_tool_result`.